Before launching a recipe-and-meal-planning assistant, a developer writes retry code for the error she expects whenever a chat changes Claude models with earlier `thinking` blocks in its history. Her tests never trigger it.

As of 2026-09-03, a model switch does not fail a Claude API request. An upgrade, a downgrade, a round trip to another model and back, and a downgrade combined with an edit to the history all return 200. This holds in both modes of `prefix_mismatch_behavior`, the setting for how the API handles a changed conversation prefix: `"error"` and `"drop_block"`. The behavior was observed with `claude-opus-5`, `claude-opus-5-5`, `claude-fable-5` and `claude-fable-5-1`. She can remove the switch-specific retry path and look at whether earlier reasoning survives each switch. Because the observation is dated, the Preserved thinking page is the place to confirm the current rule.